**Worked example: a first Code Mode session on Amazon Bedrock**

A platform engineer uses Claude Code in the terminal with Amazon Bedrock and wants to try Code Mode, then see the token use in traces.

She begins with the version:

```
claude --version
```

Code Mode support in terminal sessions on Bedrock arrived in Claude Code 2.1.331 (November 23, 2026), together with Google Cloud's Agent Platform, Microsoft Foundry and Claude Platform on AWS. Her install reports 2.1.332, so it qualifies.

Next she runs:

```
claude doctor
```

The API connectivity section, also added in 2.1.331, has two kinds of outcome. It reports whether the API can be reached, giving the HTTP status or the error, or it explains why it wasn't tested.

She works for an afternoon, stops, and resumes the session the next morning. The script variables from the earlier Code Mode work are gone, and 2.1.332 (November 25, 2026) improved resuming so that Claude is told this up front. That release also improved Claude in Code Mode to confirm before discarding worktree changes, read artifact files before publishing them, and update an existing artifact instead of creating a second.

Finally she opens the traces and finds the `claude_code.llm_request` spans. Version 2.1.331 added `gen_ai.usage.*`, `gen_ai.response.model` and `gen_ai.operation.name` to them. She labels her `gen_ai.usage.input_tokens` chart "input tokens, prompt cache tokens included", because that attribute includes them.